**A 400 error when thinking is switched off**

Upgrading from Claude Sonnet 5 to Claude Sonnet 5.6 breaks a Messages API request that turns thinking off: Sonnet 5 runs it, and Sonnet 5.6 responds with a 400 error. Sonnet 5.5, Opus 5.5, Opus 5.6, Fable 5, Fable 5.1, Fable 5.2, Mythos 5, Mythos 5.1, Mythos 5.2 and Mythos Preview return that error too. The setting that all of them refuse is the `"disabled"` type of the `thinking` field:

```json
"thinking": {"type": "disabled"}
```